A support agent that answers questions by reading a product's help site and changelog site knows its destinations in advance, even though it works entirely through web search and web fetch. In Claude Managed Agents (beta), such an agent's cloud environment can stay on `limited` networking, with no need for `unrestricted`. The developer adds both hostnames to the environment's host list, which applies to `web_search` and `web_fetch` under `limited` mode. Those hosts then open to the sandbox itself too, since the list in question, `allowed_hosts`, is not specific to the web tools.